To keep a user's mod from loading in Claude Code when the organization's load check throws an error, the policy mod needs two changes. First, the check that runs on `plugin.register` (the event for a mod about to load) becomes a named function, for example `async function checkMod($, e, next)`. Second, the registration gains an error handler in this shape, with the fallback decision in its body:

```javascript
on('plugin.register', checkMod).catch(async ($, e, next) => { ... })
```

That `.catch` handler is what turns a fail-open check into a fail-closed one for thrown errors. A check that runs past its time limit is a separate case, and the handler isn't dependable for it.